Counsel for a software vendor holds an email in which the customer's manager accepted a delivery. She wants the manager to admit it under oath so that she can use the point later in the case.

That is a good-fact section in the outline written by the `/deposition-prep` skill, from the litigation-legal plugin in Anthropic's claude-for-legal repository. The template lays it out this way:

```markdown
## II. [Good fact topic]

**Goal:** Establish [fact] for use at summary judgment / trial.

**Documents:**
- [Bates] — [description] — [why it matters]

**Questions:**
[The sequence. Each question closed. Build to the admission.]
```

The goal names the fact to establish for summary judgment or trial. Each document is listed by Bates number (its identifier in the production), a description and the reason it matters. The questions then run as a closed sequence that builds to the admission.